**Q: I prepaid a whole year of Claude Pro and most of it is still unused. What's left is worth more than the Max price. What happens to that if I move to Max?**

It comes back to you as account credit. When you move from an annual Claude Pro plan to a Max plan and the remaining balance on the annual plan is greater than your Max plan price, you receive a credit to your account for the remaining balance. That credit is applied to future subscription costs. Upgrades for subscriptions bought through Google Play work differently: unused value from the previous plan is converted into extra days on the new plan, and the new plan is charged at full price.